A phone call, a change of audio route or a move to the background can each cause a failure in an iOS app that uses the Zoom Meeting SDK, according to the iOS lifecycle guide in the partner-built Zoom plugin for Claude. Step five of that guide's core sequence is devoted to background/foreground transitions and interruption recovery. Among the failure domains the guide lists, these three events are grouped under the name "app lifecycle interruption."